**Q: If I see `rbac_role_grant_updated` with `action` set to "requested", can I conclude that the role now has the capability?**

You can't conclude that from this record. The `rbac_role_grant_updated` activity, returned by the Claude Compliance API at `GET /v1/compliance/activities`, captures the admin's change to an RBAC (role-based access control) custom role: either asking for a capability grant or removing one. Whether the grant is actually in effect on the role at the moment is reported separately.

The activity tells you three things about the change. The `action` field is `"requested"`, `"removed"` or `"unspecified"`. The `grant_type` string names the type of capability grant, and `role_id` identifies the custom role concerned.